History that predates a summary sometimes has to stay in your Claude API requests. With threshold compaction (beta, `compact_20260112` edit), that happens when an async tool call is unfinished at the `compaction` block. Send all earlier messages along with the block, and continue doing so after the tool completes. The point of release is a subsequent block that contains a summary with no call in progress. Remove the messages sooner and the call's later results produce the `unexpected tool_use_id` error.